Zeros sit in the `usage` field of a trial result from a used-car listing writer powered by Claude. The score on that row looks fine, so the developer is inclined to start the full run and sort out token counts later.

The claude-api skill's eval workflow says to stop and fix the runner first. A pilot row, meaning the result written by the first small run, counts as complete only when every field that reporting needs is present and non-trivial: `model`, `usage`, the trace file, and each guardrail field the user picked. Anything missing or zero in the pilot will be missing or zero across all N cases, and after the full run it usually cannot be reconstructed. The developer repairs the code that records `usage`, reruns the pilot, and starts the full set only once a single row has everything filled in.